A custom role default model sets the starting Claude model for members assigned to that role in an Enterprise organization. To configure it, an admin clicks the role or creates a new one, opens the Models tab, selects a model under Default model, and clicks "Save role." Roles are set to "Organization default" unless a specific model is chosen, and the list is limited to models the role has access to.